Duplicate callbacks on rejoin are the reason to remove listeners when a Zoom Video SDK iOS app cleans up. Cleanup also means leaving or ending the session and releasing the helper and client resources. On the upgrade side, SDK version compatibility gets another check ahead of any deployment update. This advice is the cleanup and upgrade step of the Video SDK iOS 5-Minute Preflight Runbook in the partner-built Zoom plugin, part of Anthropic's knowledge-work-plugins repository.